The sound will not play on a retired engineer's Windows PC, where he is building a spoken assistant as a hobby. The instructions he found for Mac and Linux use install commands that are not meant for his machine, and he wants to know what to do instead.

For Windows, the ElevenLabs <> Claude cookbook in the anthropics/claude-cookbooks repository lists separate steps for audio playback failures and errors like `ImportError: PortAudio library not found`. He installs FFmpeg from ffmpeg.org (https://ffmpeg.org/download.html) and adds FFmpeg to his system PATH. No separate PortAudio step is listed, because the cookbook says PortAudio typically installs automatically on Windows with sounddevice, the package that the cookbook's script uses for microphone recording. He finishes by reinstalling the Python dependencies:

```bash
pip install -r requirements.txt
```